The setup file for Enterprise Frontier Safeguards (beta) storage on Amazon S3 comes from the Claude Console's **Connect storage** dialog and creates the IAM roles that give Anthropic access to your bucket. If the file you receive uses fixed role names, such as `anthropic-efs-ingest`, don't run it. Contact your Anthropic account team instead. A bucket with fixed role names can't receive Transcripts and Safety Cases.